**Q: My installed `anthropic` Python package has no `client.beta.organization`. Is that the wrong name for the admin endpoints?**

The name is right, so check your package version. The Anthropic Python SDK wraps the Admin API, the organization management endpoints under `/v1/organizations`, as `client.beta.organization`, and `anthropic` 1.1.0 is the first release that includes it. Earlier releases don't have it. Upgrade with:

```
pip install -U "anthropic>=1.1.0"
```

If you're following the Claude Cookbook's Admin API notebook (published August 26, 2026), you also need Python 3.11 or later. That notebook installs `python-dotenv` alongside the SDK so that it can load an admin key from a `.env` file.